**I design protein binders de novo and a colleague mentioned Binder Gauntlet. My understanding is that everything it outputs is computational prediction. Do I have that right?**

You do. The anthropics/life-sciences README says of this skill, "All results are computational predictions." Binder Gauntlet is one of the skills in the Life Sciences Marketplace for Claude Code, with the plugin ID `binder-gauntlet@life-sciences`. It does three things with de novo designed protein binders: it validates them using independent re-prediction and controls, it profiles their developability, and it writes a dossier that states what was not checked. After adding the marketplace with `/plugin marketplace add anthropics/life-sciences`, install it with `/plugin install binder-gauntlet@life-sciences`.